**Q: I'm brand new to Managed Agents. Where in the Python library do I make a session, look it up later, and change it?**

All three operations live on `client.beta.sessions`, in the beta namespace of the Anthropic Python SDK. A new session comes from `create(**params)`, which sends POST `/v1/sessions`. To fetch one you already have, pass its ID to `retrieve(session_id)`, a GET on `/v1/sessions/{session_id}`. Changes go through `update(session_id, **params)`, and that call uses POST on `/v1/sessions/{session_id}`, the same path that `retrieve` reads.

Whichever of the three you call, the result is a `BetaManagedAgentsSession` object, so the same code can handle the output of each.

```python
session = client.beta.sessions.retrieve(session_id)
```